Mei's team has committed a shared list of instruction files that Claude Code should skip in their monorepo. She wants to skip one more for herself, and she is about to copy the whole team list into her personal settings for fear of replacing it.

The copy isn't needed. The `claudeMdExcludes` setting, which skips CLAUDE.md and rules files, can be set at any settings layer: user, project, local or managed policy. The arrays merge across layers, so her entry adds to the team's entries. In `.claude/settings.local.json` she writes only:

```json
{
  "claudeMdExcludes": ["/home/user/monorepo/other-team/.claude/rules/**"]
}
```

Patterns use glob syntax and are matched against absolute file paths, so she gives a full path like this one or a pattern such as `**/monorepo/CLAUDE.md`. The setting can't exclude an organization's managed CLAUDE.md.